**When tool definitions inflate Claude API input cost**

The first thing to measure in a tool-heavy application is the token count of its tool schemas. A total below about 10K tokens is too small to optimize this way, since adding a lookup step would be overhead. Where the definitions are numerous or bulky and exceed that rough threshold, the feature to reach for is tool search with `defer_loading`.